Seeing how people use Claude in a Claude Enterprise organization is possible in the Analytics dashboard in claude.ai. A program that reports on that subject, or on Claude Code use, calls the Analytics APIs. Tokens and spending are a separate matter: when the report has to show token usage and cost, the right choice is the Usage and Cost Analytics API, despite the word "Analytics" appearing in both names.